An agent in Claude Managed Agents can lose its inference geography pin during an update that was meant only to adjust the effort level. Take an agent pinned to `"us"` that receives this body at `POST /v1/agents/{id}`:

```json
{"model": {"id": "claude-opus-5-6", "effort": "high"}}
```

Afterward the pin is gone. The reason is that a supplied `model` object replaces all stored `model` fields apart from `effort`, and this one left out `inference_geo`.